**The InstructionsLoaded event and its input in Claude Code**

Claude Code fires the `InstructionsLoaded` hook event each time a `CLAUDE.md` or `.claude/rules/*.md` file is loaded into context. Some files load eagerly, at session start. Others load lazily, later in the session: a nested `CLAUDE.md` when Claude accesses its subdirectory, for example, or a conditional rule when its `paths:` frontmatter matches. From v2.1.346 on, the event also fires when Claude reads `AGENTS.md` directly.

A hook handler for this event receives JSON that describes the load. Beyond the common input fields, three fields identify the file and the cause:

* `file_path` is the absolute path to the instruction file.
* `memory_type` is the file's scope, one of `"User"`, `"Project"`, `"Local"` or `"Managed"`.
* `load_reason` tells why the file loaded: `"session_start"`, `"nested_traversal"`, `"path_glob_match"`, `"include"` or `"compact"`. The last value marks instruction files being re-loaded after a compaction event.

```json
{
  "session_id": "abc123",
  "transcript_path": "/Users/.../.claude/projects/.../transcript.jsonl",
  "cwd": "/Users/my-project",
  "hook_event_name": "InstructionsLoaded",
  "file_path": "/Users/my-project/CLAUDE.md",
  "memory_type": "Project",
  "load_reason": "session_start"
}
```

Three more fields depend on the kind of load, and the session-start input above has none of them. `globs` carries the path glob patterns from the file's `paths:` frontmatter and is present only for `path_glob_match` loads. `trigger_file_path` accompanies lazy loads and names the file whose access caused the load. `parent_file_path` accompanies `include` loads and points to the instruction file that included this one.